Removing one participant's cloud resources after the "Ship Your First Managed Agent" workshop is the job of `python cleanup.py`, which the README suggests trying with `--dry-run` before a real run. The script deletes only what appears in that user's own state file. Restarting the dashboard app adds no new resources either, because saved resource IDs are reused. Both behaviours depend on the file where those IDs are kept, `.sre-state.json`.